**Study notes: which local session fields hold still, and which move**

Reading the same Compliance API local session twice can produce different values. A local session is a Claude Enterprise user's session on their own machine, captured as a series of Claude API calls.

| Field | Behavior over time |
| --- | --- |
| `id` | The key for deduplicating when the list is walked again. |
| `user.id` | Always set, even after the account is deleted. |
| `user.email_address` | `null` once the account is deleted or the user is no longer a member of an organization the key can read. |
| `workspace_id` | `null` if the session was not associated with a workspace. |
| `created_at` | UTC time of the earliest retained call. It advances as older calls pass the retention limit. |
| `updated_at` | UTC time of the last call. Expiry of older calls leaves it alone. |
| `product_surface` | The product, taken from the most recent activity, so it can change. |

When the last remaining call ages out, the session is no longer returned at all.

`updated_at` also depends on the endpoint. In list results it is a lower bound. A session still active at a page boundary, or at the upper end of a `created_at` window, can momentarily show an earlier time than its true last activity. Fetching the session or its messages directly always reflects the exact latest retained call. For that reason, periodically reconciling an older window is more thorough than simply widening the overlap between polling windows.

One concrete `product_surface` change involves the Google add-ins. The API started recording their values on October 5, 2026. A Google Slides session last active on or before that date can read `office_agents`, and it becomes `office_agents/google_slides` if the user works in it again.